**Q: So written policies and incident procedures are just the starting point for agent governance, and the long-term aim is to automate enforcement. Correct?**

A: Correct. Anthropic's "Zero Trust for AI agents" guide says that starting with documented policies and incident response procedures gives an organization a baseline to build on. As governance matures, the goal is to move policy enforcement from periodic reviews into automated checks embedded directly in deployment pipelines. The guide's three tiers follow that path: documented policies at Foundation, a formal framework with regular policy reviews at Enterprise, and policy checks integrated into deployment pipelines at Advanced.